A compensation manager is about to copy the company's US offer letter for an engineer in another country, with the usual benefits and stock grant left as they are.

The international-expansion skill in Anthropic's employment-legal plugin puts HR/Total Rewards work ahead of that step, as required before an offer is made. HR benchmarks benefits, benchmarks compensation against the local market, and confirms which benefits are mandatory and which are supplemental.

Legal, for its part, asks HR which benefits are legally mandatory in the country and which are market-standard. The skill gives the reason: the company does not want to accidentally promise more than required or less than market. Legal also asks whether the standard equity package is competitive in that market, or whether local practice differs significantly. The manager should have those answers before the letter goes out.